A developer at a veterinary clinic chain has started hand-writing one wrapper function for each tool on an internal scheduling server that speaks the Model Context Protocol (MCP). There are dozens left to write.

For a Claude Managed Agents (beta) self-hosted sandbox, the Anthropic SDK's client-side MCP helpers do that conversion. They turn the server's tools into the runnable tools that the worker, the process executing tools in your sandbox, accepts. The helpers need an MCP SDK installed next to the Anthropic SDK.

Python:

```bash
pip install "anthropic[mcp]" "mcp>=1.24"
```

TypeScript:

```bash
npm install @modelcontextprotocol/sdk
```

Go:

```bash
go get github.com/modelcontextprotocol/go-sdk
```

The Python command adds the `mcp` extra to the Anthropic package and sets 1.24 as the minimum version of `mcp`.